**Q: What can I pass for the inference geo filter?**

Three strings are valid. The beta organization Analytics API on the Claude platform defines the type like this:

```
BetaAnalyticsInferenceGeoFilter = "global" or "not_available" or "us"
```

So a `BetaAnalyticsInferenceGeoFilter` value is `"global"`, `"not_available"` or `"us"`. All three are lowercase, and `"not_available"` joins its two words with an underscore. The list is closed at those three entries: `"us"` is the only country-style code in it, and the type has no value for any other individual region.